Diego wrote a small URL helper in Rust that builds every admin request as a resource name followed by an ID. It works until he reaches one group of organization-wide settings in his Anthropic organization, where he has no ID to pass in and cannot tell what the helper should append.

Nothing needs appending. An organization's compliance settings sit at `/v1/organizations/compliance_settings`, a path with no ID in it, and the Anthropic Rust SDK exposes them as `client.organization().compliance_settings()`. To read them, `retrieve(ComplianceSettingRetrieveParams)` sends `GET` to that path. To change them, `update(ComplianceSettingUpdateParams)` sends `POST` to the same path. Awaiting either call returns `OrganizationComplianceSettings`, so Diego can drop his helper here and print both results with one function.

```rust
// GET /v1/organizations/compliance_settings
client.organization().compliance_settings().retrieve(retrieve_params).await

// POST /v1/organizations/compliance_settings
client.organization().compliance_settings().update(update_params).await
```